# Part 2 of the product-legal Cold-Start Interview: The Review Process

The product-legal plugin in Anthropic's claude-for-legal GitHub repository is configured through a skill named cold-start-interview, which tells Claude how to question product counsel about their company. Part 2 covers the launch review process and is allotted 3-4 minutes.

It opens with a request for documents. Claude is told to ask whether the user has an existing launch review framework, a risk calibration table or prior launch review memos, which can be pasted in or shared by file path. When something is supplied, Claude is to read it, extract the categories, the P0/FYI cuts (which issues block a launch and which are merely noted) and the house format, confirm what it found, and skip the matching detailed questions. A user who says "no" gets the questions one at a time.

One group of questions concerns intake: whether the launch tracker is Jira, Linear, Asana or a spreadsheet, whether product managers know to loop counsel in or counsel learns of launches from the launch calendar, and how much lead time is usual and whether it is enough.

Another group concerns the framework. Claude asks which categories every launch is checked against, such as contractual, privacy, IP and regulatory; whether the review is a formal sign-off or advisory; and whether its output is a memo, a ticket comment or a Slack thread. The categories named here become the section headings of every launch memo from `/launch-review`.

Part 2 ends with an offer that applies only when the user uploaded no framework or past reviews. Claude then proposes writing up the captured categories, risk calibration and house format as a standalone launch review framework, which the user can share, maintain, circulate or hand to a new hire.